**I assumed `status_code` on Cowork's `api_error` events is always an integer, so I typed the column that way. Now some rows won't parse. Why?**

The attribute isn't an integer. On the `api_error` event, which Cowork's OpenTelemetry export (Team and Enterprise plans) logs when an API request to Claude fails, `status_code` holds the HTTP status code as a string. When the failure isn't an HTTP error, the value is `"undefined"`, and that word can't be converted to a number.

Store the attribute as a string, or handle `"undefined"` as its own case before you cast the remaining values. For those non-HTTP failures, read the `error` attribute on the same event, which contains the error message.